A developer looking for where to set worker pool size, capacity or network rules on a self-hosted Claude Managed Agents environment will find no such options in its config. Those decisions belong to the infrastructure you operate, so the config carries only a type. Creating the environment in Python takes a name plus that one-key dictionary, passed to `client.beta.environments.create`:

```python
environment = client.beta.environments.create(
    name="self-hosted",
    config={"type": "self_hosted"},
)
```

Here `client` is an `anthropic.Anthropic()` instance.